Which platforms could store a Messages API conversation on the server as of November 2, 2026? The Claude API could, along with Claude in Microsoft Foundry and Claude Platform on AWS. On Google Cloud, the listed offering was Claude Models on Google Cloud (Anthropic managed). On these four platforms, the `message-threads-2026-08-12` beta header gave access to the feature, which is named message threads.